**Finding the details of a tool call in Claude's response**

To run a function on Claude's behalf, a program needs the function's name (for example `get_current_datetime`) and the inputs to pass, and it needs a way to keep track of the call. Claude's assistant message provides all of this in one block of its `content` list: a function name, input parameters that follow the developer's JSON schema, and a tracking ID. The block is marked with the type `"tool_use"`. The Claude Academy course on Claude with Google Cloud's Vertex AI calls it the ToolUse block.